On a brand-new laptop, the first thing a translator-marketplace developer did with the `ant` CLI was an admin sign-in to his Claude Console organization. The work is finished, and he wants the machine to stop acting with the organization-wide `org:admin` scope.

That sign-in, `ant auth login --profile admin --admin`, made `admin` the CLI's active profile (a named sign-in), and the cleanup depends on whether another profile exists. He has none, so he runs:

```bash
ant auth logout --all
```

This revokes the tokens on the server and removes every profile and credential, so `admin` doesn't remain active. On his older desktop, where `default` was active before the admin sign-in, the right step is to switch back to it:

```bash
ant profile activate default
```

With any other previous profile, he switches back to that one. After a switch, the admin profile's credential stays on disk.